**`phone_numbers` path of a Zoom Phone auto receptionist**

The `phone_numbers` path under an auto receptionist in the Zoom Phone API controls which numbers are assigned to it. POST assigns phone numbers. DELETE on the same path unassigns all of them, while DELETE with a `phoneNumberId` appended unassigns only that one number. The Zoom plugin's Phone reference lists the three operations as follows.

```
POST   /phone/auto_receptionists/{autoReceptionistId}/phone_numbers
DELETE /phone/auto_receptionists/{autoReceptionistId}/phone_numbers
DELETE /phone/auto_receptionists/{autoReceptionistId}/phone_numbers/{phoneNumberId}
```